Rystad Energy - Ask Data, a plugin in the Claude marketplace, provides two tools, `cube_search` and `get_cube_data`. The plugin connects Claude to Rystad Energy's data cubes, the company's proprietary datasets such as UCube and PowerCube, so that users can ask analytical questions in plain language and receive numbers in the conversation. These two names make up its whole tool list.